**Reading the pointer at the front of a fallback error**

Three errors tied to server-side fallback, the Claude Platform beta in which the API retries a refused request on another model, are easier to fix once you know what each message points at. All three are 400 `invalid_request_error` responses.

The first points into a batch:

```text
requests[{index}] (custom_id='{custom_id}'): The `fallbacks` parameter is not supported for batch requests.
```

Its prefix identifies the offending request twice, once by position in the batch and once by its `custom_id`. The precise pointer can mislead, because the damage is wider than one item: a single request carrying `fallbacks` gets the entire batch rejected. Take the field out, and handle refused batch requests afterwards with a separate retry.

The second points into a conversation:

```text
messages.{i}.content.{j}: Input tag 'fallback' found using 'type' does not match any of the expected tags: {tags}
```

Here `messages.{i}.content.{j}` is the path to a content block of type `fallback` in the message history. The block is where the error surfaces, but the cause is the request, which lacks the `server-side-fallback` beta. Send the beta, for example `server-side-fallback-2026-07-01`, on this request and on all other requests of the conversation.

The third points at a platform:

```text
The `fallbacks` parameter is not supported for Azure AI Foundry requests.
```

"Azure AI Foundry" in this message is another name for Microsoft Foundry, where server-side fallback is not available. Use client-side fallback or write your own retry there.